Ingrid's publishing team wants one set of markdown conversion instructions that works for any document, with only the ID changing. She writes the team's Model Context Protocol (MCP) server in Python.

An MCP prompt, a pre-built instruction template, can take arguments. The function declares each argument with a `Field` description, inserts it into the text with an f-string and returns a list of messages:

```python
from mcp.server.fastmcp.prompts import base

@mcp.prompt(
    name="format",
    description="Rewrites the contents of the document in Markdown format."
)
def format_document(
    doc_id: str = Field(description="Id of the document to format")
) -> list[base.Message]:
    prompt = f"Reformat document {doc_id} with markdown syntax."
    return [base.UserMessage(prompt)]
```

`doc_id` is the piece that varies per use. The f-string places it in the instructions, `base.UserMessage` wraps the finished text, and the returned list is sent to Claude.